The `triage-nda` skill in the Legal plugin of Anthropic's knowledge-work-plugins repository addresses non-disclosure agreements that impose a perpetual confidentiality obligation. Its standard position is a term of 2-5 years from disclosure or termination, whichever is later, although trade secrets may warrant protection for as long as they remain trade secrets. The redline, or proposed edit, replaces the perpetual obligation with a defined term and offers a trade secret carveout that gives qualifying information longer protection.